**PHP is throwing `Error: Unknown named parameter $betas` on my models call. Anything else I should watch for while fixing it?**

The error appears because `$client->models->list()` and `$client->models->retrieve()` have no `betas` parameter in the Claude PHP SDK for API version `2026-10-21`. Send beta headers through the beta namespace:

```php
// Before
$page = $client->models->list(betas: [$beta]);

// After
$page = $client->beta->models->list(betas: [$beta]);
```

The second thing to review is positional calls. With `betas` gone from those two non-beta methods, `workspaceID` and `requestOptions` each sit one position earlier. Code that passes them by position needs adjusting, even if it never used a beta.